# On-call scenario: two failed sessions behind the Anthropic git proxy

An operator manages a Claude Code self-hosted environment (public beta, Team and Enterprise plans). Its runners use `--use-anthropic-git-proxy`, so for each session that Anthropic serves, the clone, fetches and pushes travel through Anthropic under that session's short-lived token. Two sessions fail in one morning.

The operator starts in the runner's log. On these runners a session fails to start when Anthropic doesn't serve its git, and the thing to search for is a git error naming an `api.anthropic.com` address with `/git_proxy/` in it.

**Priya's session.** The clone failed with this text in the git error:

```text
GitHub authentication required. Please reconnect your GitHub account.
```

For a user session, Anthropic relies on the GitHub OAuth token stored for the person who created it, and this message means that Priya has no working GitHub connection on claude.ai. The operator asks her to connect or reconnect GitHub in her claude.ai settings. A bot or agent session would have used a different credential, the organization's GitHub App installation token.

**Marco's session.** The log has a line containing `remote: access denied by the git proxy`. Anthropic serves this session, yet a served session can still be refused. Organization policy may deny it git access, or it may not be authorized for the repository. The operator reads the rest of the line, which states the reason.

**Recovery.** With both causes resolved, the operator restarts the runners that failed the sessions. Priya and Marco then each send a message in their session. An Owner selecting **Retry** would work as well.